`LINEAR_ALLOWED_ORG_IDS` is a setting in the `.env` file of the Linear × Claude Managed Agents quickstart (anthropics/claude-quickstarts). It has two uses: pinning which Linear workspace owns the bridge, and serving more than one workspace. Without it, the first workspace to install becomes the owner. The organization ID of a workspace can be found in the server output, since the server logs it on install.